Sofia maintains an internal MCP (Model Context Protocol) server that her team connects to Claude Code. One tool's description runs to about 3,000 characters, and she had trimmed its usage notes to stay within 2,048 characters.

She can restore them. Claude Code 2.1.296 (October 9, 2026) changed the default limit from 2,048 to 4,096 characters. The limit covers two things: MCP tool descriptions sent up front, and MCP server instructions. Her 3,000-character description fits under the newer default for teammates on 2.1.296 or later, though she still has to keep each text within 4,096 characters.

An exception came in version 2.1.299 (October 14, 2026): tool descriptions and server instructions from Anthropic's first-party MCP servers at `api.anthropic.com` began reaching Claude in full instead of being cut at 4,096 characters. That change was for those first-party servers, and Sofia's server is not one of them.